**I wanted two turns preserved after a Claude compaction, so I used `history[-2:]`. Only one question and answer survived. What did I miscount?**

You counted messages instead of turns. Anthropic's Python example for keep-tail compaction (Claude API beta, header `compact-2026-09-04`) defines a turn as one `user` message together with the assistant reply to it. A turn is therefore two messages, and two turns begin four messages from the end:

```python
KEEP_TURNS = 2
split = -2 * KEEP_TURNS  # -4
older, recent = history[:split], history[split:]
```

The example splits right after appending an assistant reply, so `recent` opens with a `user` message. `older` goes into the compaction request, and `recent` is sent verbatim after the returned block. If your history contains tool calls, also confirm that each call shares a side with its result.